The **Quick access shortcut** setting in Claude Desktop on Mac determines which keys open quick entry, the text box for messaging Claude from any application. Its default is double-tap Option. If that conflicts with another app, the setting offers two alternatives: Option + Space, or a custom keyboard shortcut chosen so that it doesn't collide with other applications. The setting is located in **Settings > Desktop app** (**Settings > System**, under **This computer**, in the older Settings layout).